More accurate answers were the benefit Anthropic claimed in October 2024 for letting Claude process information and execute code in Claude.ai. The company said the improvement built on Claude 3.5 Sonnet's "state-of-the-art coding and data skills," a characterization that was Anthropic's own. The feature that supplied the ability to run code, specifically JavaScript, was called the analysis tool.